**Which addresses will Inference hooks flat-out reject? I'd rather not find out by trial and error.**

Three groups are ruled out for an Inference hooks endpoint (a Claude Enterprise feature):

- A URL whose host is `localhost` or an IPv6 address is refused.
- Private, loopback, and carrier-grade NAT ranges are refused at connect time.
- Reverse-tunnel hosts, meaning ngrok and similar tunnel services, are unsupported because Anthropic's network policy blocks them.

What's left is the intended setup: run your AI security server, the HTTPS service that gives allow or deny verdicts, on a domain you control, at a publicly routable `https://` URL on port 443.